**Q: We run Claude in Slack, and I'd love to know how much usage comes from people asking it things versus Claude acting on its own. Does the usage report separate that?**

It does, through `claude_tag_category`, the spend category for Claude Tag (Claude in Slack). Add `group_by[]=claude_tag_category` to `GET /v1/organizations/analytics/usage_report` and rows carry one of these values:

- `engaged`: a person addressed Claude in a channel or thread
- `proactive`: Claude responded without being addressed
- `scheduled`: a scheduled routine ran
- `monitoring`: Claude watching a channel it was asked to monitor
- `dm`: direct messages with Claude

The field is null for usage that is not Claude Tag, and new categories may be added over time. This legacy endpoint needs a Claude Enterprise plan and a key with the `read:analytics` scope.